A museum's cataloging agent is tested on one laptop and will later run in a cloud. The developer chose a place to keep uploaded scans but hasn't told the server which folder, bucket or container to use.

On a self-hosted Claude Managed Agents server, `files.store.backend` picks the Files API store, and each choice has its own location settings. None of these has a default:

| Backend | Setting | Environment variable |
| --- | --- | --- |
| `directory` | `files.store.directory.path` | `CMA_FILES__STORE__DIRECTORY__PATH` |
| `gcs` | `files.store.gcs.bucket` | `CMA_FILES__STORE__GCS__BUCKET` |
| `azure` | `files.store.azure.account` | `CMA_FILES__STORE__AZURE__ACCOUNT` |
| `azure` | `files.store.azure.container` | `CMA_FILES__STORE__AZURE__CONTAINER` |

The laptop can use `directory`, which suits servers on one host, and the path must point to a directory that already exists. In the cloud, `gcs` needs the bucket name, while `azure` needs the storage account and a container in it. Both cloud backends require `store.backend: postgres`.